The Affinity MCP server connects Claude to the Affinity by Canva desktop app, and five of the eleven tools on its Claude marketplace listing relate to the SDK. Two of them have documentation in their names, `list_sdk_documentation` and `read_sdk_documentation_topic`. Two refer to hints, `search_sdk_hints` and `add_sdk_hint`. The fifth SDK-related tool is `report_sdk_issue`.